A school-scheduling software vendor manages its Claude organization through a configuration tool that accepts nothing but an API key. An admin turned on **Allow API keys to perform sensitive actions** in the Claude Console, yet the tool's Console Admin API key still can't update where telemetry goes. The developer has resorted to planning that step as a manual chore.

The key type is the obstacle. A Console Admin API key belongs to no user or service account, so even with the setting on it can't set a workspace's External Storage or human review, manage OpenTelemetry destinations or the workspaces they cover, or send `data_controls` requests.

For these Claude Admin API requests, an access token is the first choice. Since this tool can't send one, the developer should replace the Console Admin API key with a personal key or a service account key that's scoped to the organization, and leave the setting on while the tool needs it.